Tomás, head of IT at an architecture practice, wants a small group to try the merged chat and Cowork experience before the whole firm does. He also worries that his three support technicians will get questions they can't answer. Two pieces of the Claude Enterprise end-user rollout kit on Claude Academy match these needs.

The rollout plan template is written for admins and IT. Tomás uses it when he plans the pilot and the org-wide rollout of unified Claude, the single experience that combines chat and Cowork. The IT helpdesk cheat sheet is written for the internal support team, and its moment is before the pilot starts, so he hands it to the technicians ahead of that date.

Organizations using zero data retention for Claude Code, the HIPAA-ready configuration, or customer-managed encryption keys are outside the kit's scope, because unified Claude isn't yet available to them.